**How Claude Code 2.1.84 and 2.1.86 cut token and context use**

Claude Code, Anthropic's agentic coding tool, sends a model text measured in tokens, and that text fills the model's context. Several changes in releases 2.1.84 and 2.1.86 either shrank this text or improved reuse of the prompt cache, which holds previously processed prompt content.

*Smaller inputs.* In 2.1.86 the Read tool moved to a compact line-number format and began deduplicating re-reads of files that had not changed. The same release lowered the overhead of mentioning a file with `@`, because the raw string content is no longer JSON-escaped. Skill descriptions in the `/skills` listing were capped at 250 characters, and the `/skills` menu started sorting alphabetically for easier scanning.

*Bounded MCP text.* MCP servers supply external tools, each with a description. Release 2.1.84 limited tool descriptions and server instructions to 2KB so that servers generated from OpenAPI definitions could not bloat the context. It also deduplicated any server configured both locally and through a claude.ai connector, keeping the local config.

*Better cache reuse.* Release 2.1.84 made global system-prompt caching work when `ToolSearch` is enabled, including for users who have MCP tools configured. Release 2.1.86 raised the prompt cache hit rate for Bedrock, Vertex and Foundry users by taking dynamic content out of tool descriptions.

*Stale sessions.* A user who comes back after 75 or more minutes sees an idle-return prompt, added in 2.1.84, that suggests `/clear`. Its purpose is to reduce unnecessary token re-caching on stale sessions. That release addressed a second kind of idleness too: a background bash task that appears stuck on an interactive prompt raises a notification after about 45 seconds.